# Decision guide: tightening permissions on a running TypeScript Agent SDK session

Three methods on the TypeScript Agent SDK's `Query` object change what a running session allows. All three are available only in streaming input mode, and the right one depends on what needs to change.

**The permission mode of the whole session.** Call `setPermissionMode()`. Passing the `permissions.defaultMode` key to `applyFlagSettings()` is not a substitute, because the running session keeps the mode it already had.

**The permission rules.** Call `applyFlagSettings(settings)`, which changes settings without restarting the query. `setModel()` and `setPermissionMode()` are dedicated setters for one key each, while `applyFlagSettings()` is the general form and takes any subset of the settings keys. A typical use is tightening `permissions` after the agent has read untrusted input. Repeated calls merge shallowly at the top level: a second call containing `{ permissions: {...} }` discards the whole `permissions` object from the earlier call, so each call should carry the complete object you want. The method is TypeScript-only, and the Python SDK has no equivalent.

**The tools of one MCP server.** Call `setMcpPermissionModeOverride(serverName, mode)`, available from TypeScript SDK v0.3.187. It applies a mode stricter than the session's to that server alone, which fits a session that skips per-action prompts while one server's tools should still be reviewed. Check the session mode before relying on it. The override counts only in `bypassPermissions` or `auto`, and Claude Code ignores it in every other mode, so it cannot be used to grant a server more than the session permits.

| Goal | Method |
| :- | :- |
| Change the session's mode | `setPermissionMode()` |
| Replace permission rules | `applyFlagSettings()` |
| Review one MCP server's tools | `setMcpPermissionModeOverride()` |